Up to 50 files per request is the limit on the full security scan that the Aikido Security plugin runs in Claude Code. The files it scans are the ones created or edited during the session, and the user does not have to pick them out, because Aikido Security identifies them automatically.